**I don't know up front how many items my MCP job will process. Should I leave `progress` at 0 until I can compute a total?**

No, keep raising it. In a Model Context Protocol (MCP) `notifications/progress` notification (spec 2026-07-28), `progress` is a number for the progress made so far, and it should increase every time progress is made, even when the total is unknown. The `total` field is optional: it gives the total number of items to process, or the total progress required, if you know it. When you don't know it, leave it out. You can also add the optional `message` string, for example `"Reticulating splines..."`, to describe the current progress in words.